**We want to convert all our `ant apply` YAML to Markdown so we can write text under the config. What happens to that text?**

It is sent to the Claude API rather than treated as a comment. The frontmatter is the request body, and the prose fills the text field of that resource kind:

| Kind | Where the prose goes |
|---|---|
| Agent | `system` |
| Environment | `description` |
| Memory store | `description` |
| Deployment | The message that starts each session |
| Vault | No text field |

Be careful with vaults. A vault's only fields are `display_name` and, optionally, `metadata`, so `ant apply` refuses a vault Markdown file that has prose. Keep it as YAML, or leave the Markdown body empty. Vault files need `ant` CLI version 1.34.0 or later, and the command itself needs 1.30.0 or later.